**Briefing: The Agent-Run Research Loop in Quantitative Investing**

**Subject.** One of the ways of using Claude in quantitative research that Anthropic describes in its guide "The AI Investment Firm" is running the research loop with agents. Several agents take on separate roles in producing and scoring signals, the candidate trading ideas that are tested in code, while human researchers make the decisions.

**Who does what.**

- The *planner agent* proposes hypotheses.
- The *researcher agents* write and test signal code, working in isolated copies of the codebase.
- The *evaluator agent* scores each signal against the firm's criteria.
- The *human researchers* review the scored signals and decide which to pursue.

**Controls on scoring.** The evaluator agent relies on two safeguards. The first is multiple-testing controls, which account for the fact that many signals are being tried. The second is a holdout set, a portion of data kept aside, which the agents can't access.

**Record keeping.** In the outcome the guide gives for quantitative research, every trial is logged. That record is why the reported statistics are adjusted for the number of tests run.

**Effect on researchers' time.** According to the guide, Claude handles more of the data exploration, feature engineering, and testing, and so researchers spend more of their time judging which ideas deserve capital. Within the agent loop, their role is to review the evaluator's scored signals and choose among them.